**I assumed that testing sets of latency changes switched on together deserved early money. Our Claude eval budget won't cover everything, so where do those sets rank?**

Last. When a measured latency search on a Claude API workload can't fund its whole plan after reserving for the final re-run, spend in this order and stop where the money runs out:

1. Single-request, log and count routes, caching first.
2. The quick first pass over model configurations (model, effort and thinking settings).
3. The first full pass of configurations still in.
4. Their later passes.
5. Changes measured alone on the eval, ordered by expected saving.
6. Combinations, meaning sets of changes switched on together.

A search that runs dry at step 5 ends without testing combinations.